If an API key can read some but not all of the review cases in a notice's `case_ids`, the Claude Platform's beta Compliance API leaves that notice out when listing notices. The key needs read access to each of those cases for the notice to appear. This rule governs `GET /v1/compliance/review/notices`, which covers Anthropic's notices to the organizations within the key's reach and sorts them newest first by default. The endpoint's name is List Review Notices.